**Can I list projects from the Claude project tags API, and is there a format I can validate the IDs against?**

Neither. The project tags endpoints of the Claude Admin API (beta, for eligible Claude Enterprise organizations) don't list projects, so you have to find the project's ID another way before you call them.

Once you have it, the ID goes in the `claude_project_id` path parameter of Update Project Tags:

```
POST /v1/organizations/apps/projects/{claude_project_id}/tags
```

Treat that value as an opaque string. Store it and pass it along unchanged, and don't parse it or write checks that depend on its structure.